**Q: Our team loves writing about our people, but that part is worth fewer points than others. Am I right that effort should follow the points?**

Yes, according to the grant-rfp-writer skill in Anthropic's Small Business plugin. It treats a solicitation's evaluation section as the scoring rubric, published, and as instruction for weighting the writing. Its drafting reference gives this sample:

```
Technical approach       40 pts
Past performance         30 pts
Key personnel            20 pts
Price                    10 pts
```

Care goes where the points are. The reference says small organizations routinely write whichever part they find most interesting rather than the one worth the most points, and then lose by a margin the reallocation would have covered.